The owner of three Oregon stores opens the weekly sales breakdown and finds only two locations listed. Portland was there last week, so she assumes the data is broken and goes looking for the fault. In fact, Portland simply sold nothing.

Anthropic's Small Business plugin heads this off in its report-builder skill. The skill's gotchas file tells Claude to keep a group with no activity in the report as a zero row with a short note:

```
Sales by location:
  Salem      USD 18,200
  Eugene     USD 19,000
  Portland   USD 0        (no sales recorded this period)
```

The file states its reasoning in one line: "A zero is information; a missing row is noise." The zero tells the owner what happened at that location, while a vanished row sends her hunting for a problem that doesn't exist.